Before writing any application code, Dmitri, a systems administrator, wants a quick terminal check that he can pull a single Claude project document. He has a compliance API key and a document identifier, and he would like one command to paste into a runbook.

The Compliance API's Get project document content endpoint can be called directly with curl:

```bash
curl https://api.anthropic.com/v1/compliance/apps/projects/documents/$DOCUMENT_ID \
    -H 'anthropic-version: 2026-10-21' \
    -H "Authorization: Bearer $ANTHROPIC_COMPLIANCE_API_KEY"
```

Two shell variables need values. `DOCUMENT_ID` holds the document's tagged ID, such as `claude_proj_doc_abc123`, and `ANTHROPIC_COMPLIANCE_API_KEY` holds the key. The `anthropic-version` header carries `2026-10-21`. The `Authorization` header sits in double quotes so that the shell expands the key variable. A successful call returns a 200 response with the document as JSON.